On a podcast show-notes generator, the lead agent's words stream into the browser nicely, but the helpers who draft each segment seem silent. The developer has spent an afternoon trying different query parameters on the one connection the app holds.

No parameter will fix it. In Claude Managed Agents (beta) multiagent sessions, each agent runs in its own thread, and live previews, the text deltas requested with `event_deltas[]`, are scoped to a thread. The session-level stream previews only the primary thread, where the coordinator works. A child's previews are delivered on the child's stream alone and are never copied over. To see a segment being drafted, the app opens another connection to that helper's thread:

```
GET /v1/sessions/{sid}/threads/{tid}/stream?event_deltas%5B%5D=agent.message
```

Replace `{sid}` with the session id and `{tid}` with the helper's thread id. Watching several helpers live means one thread stream for each.